**Is it always safe to execute tool calls left over from a dropped stream? Some of my tools are strict.**

Not always. After a stream drops, the SDK helper for Claude API message threads (beta) keeps the part of the response that arrived. When that part ends in tool calls, the normal step is to answer them in your next message.

The rule flips if the request uses a strict tool or a JSON output format. Don't run those calls, and don't continue the thread. Start a new thread with a create request that omits the response and ends with your last message. The helper can keep the partial response, so check its params (`thread.params` in Python): if they end with that `assistant` message, remove it from `messages` first.